A freelance programmer has agreed to add Zoom meetings to a yoga studio's booking app. Before quoting a start date, he wants to know what he must have in hand to let members into a class.

The Meeting SDK authorization reference in the Zoom plugin, part of Anthropic's knowledge-work-plugins GitHub repository, lists two prerequisites for generating the JWT (JSON Web Token) signatures that the Zoom Meeting SDK uses to authenticate people joining meetings.

The first is a Meeting SDK Key and Secret, obtained from the Zoom Marketplace at marketplace.zoom.us. Sign-in is required there. The second is server-side code to generate the signatures, because they must be produced on a server to protect the SDK Secret. If the studio's app has no server component yet, he needs to add one to his plan.